The Systematic Debugging Framework is a seven-step procedure in the Debugging Guide for Autonomous Development, a prompt in the archived repository anthropics/riv2025-long-horizon-coding-agent-demo. Its steps are:

1. Stop and analyze, using the Think tool
2. Root cause analysis
3. Debugging by problem type
4. The console.log strategy
5. Common issues and solutions
6. The 15-Minute Rule, for when the agent is stuck that long
7. Verification after fixes